**Q: Reviewing the MCP deprecation of Roots, Sampling and Logging for security impact. Does it open any new holes? And was Logging considered dangerous?**

SEP-2577 (created 2026-04-14) assesses the deprecation as a net positive for Model Context Protocol security and states that it introduces no new security concerns. Logging (`logging/setLevel`, `notifications/message`) was not considered dangerous: it has minimal security implications, and the benefit of removing it is a simpler protocol surface area. The risk reductions the proposal names come from the other two features. Sampling creates attack surface for prompt injection and data exfiltration, and Roots exposes client filesystem information to servers.